A chief financial officer at a small venture firm keeps the firm's investor records in Carta and wants to ask Claude about them, and also make changes, without switching between tools all day. The Carta Investors plugin, listed on the Claude marketplace, is built for this. Its listing describes it as a set of write-capable skills, which means the skills can update investor data as well as query it. The same listing names performance benchmarks, regulatory reporting, AGM deck generation (slides for the annual general meeting) and brand extraction among the areas that the skills cover, along with others. The plugin works via the Carta MCP server. To get it, she opens the Carta Investors page on the Claude marketplace and selects "Add to Claude."